**`AnthropicException` when building a client in the Anthropic C# SDK (13.11.0)**

`AnthropicException` gained a new trigger in version 13.11.0 of the Anthropic C# SDK, released on 2026-11-19. After the upgrade, building a client threw this exception if the app contained a library compiled against a different major version of the `Anthropic` package. The check was added because a library in that state can misbehave without raising an error. Two fixes address the cause: upgrade the library, or rebuild it.